Late in the week, a civil rights clinic student looks at a neatly formatted memo with headings, issues and fact lists, and asks his teammate whether it is finished enough to submit. The application parts are still blank.

The template of the memo skill in the legal-clinic plugin of Anthropic's claude-for-legal repository answers him in a note titled "What this memo is NOT". It says: "This is a scaffold, not an analysis." The note places the educational value in the `[STUDENT ANALYSIS]` blocks, where the student applies the rule to the facts, and says that filling them in is the work. It adds: "A memo where those blocks are still empty is a memo that hasn't been written yet." By that standard his memo has not been written, and he needs to complete each `[STUDENT ANALYSIS]` block himself.